Someone who wants to know which commands the SearchAtlas Toolkit plugin for Claude offers, and what part of SearchAtlas each one relies on, can consult the plugin's built-in command reference. That reference covers every `/searchatlas:*` command and describes the SearchAtlas capabilities behind each. It is available through the command named `/help`.